A search engineer has several ways of looking up relevant material for a question and wants to compare them on the same questions. Her difficulty is that the evaluation tool she has in mind normally sends prompts to a language model, while she wants to test lookup methods.

The Retrieval Augmented Generation (RAG) cookbook in Anthropic's claude-cookbooks repository handles this in its Promptfoo retrieval evaluation, configured in `promptfooconfig_retrieval.yaml`. In Promptfoo, a provider is what receives the prompt. Instead of a standard LLM provider, the cookbook's authors wrote custom providers, one for each retrieval method found in the `guide.ipynb` tutorial notebook.

The prompt side is minimal. The evaluation skips providing a new prompt each time and merely passes the query through to each retrieval "provider":

```
{{query}}
```

Each retrieval method thus receives the query itself and is evaluated on it.